A surf shop's C# job had Claude write a paragraph for each board in one bulk submission, and the requests succeeded. The developer expected each reply to be a string she could paste onto a product page, but what she finds is a collection of content blocks.

For a succeeded result from the Message Batches API, the Anthropic C# SDK puts the response in `ok.Message`, and its `Content` holds those blocks. A short LINQ chain isolates the text:

```csharp
if (item.Result.TryPickSucceeded(out var ok))
{
    foreach (var text in ok.Message.Content.Select(b => b.Value).OfType<TextBlock>())
    {
        Console.WriteLine($"{item.CustomID}: {text.Text}");
    }
}
```

`Select(b => b.Value)` takes the `Value` of every content block. `OfType<TextBlock>()` keeps only the `TextBlock` instances, and `Text` on each one is the wording she wants. The `item` comes from `client.Messages.Batches.ResultsStreaming(batch.ID)`, and the file imports `System.Linq` for `Select` and `OfType`.